Nimble is a connector listed in the Claude marketplace on claude.com. It provides real-time web search and extraction for AI agents, and its listing carries the tagline "Real-time web search & extraction for AI agents". The listing page has an "Add to Claude" link, which is how a user adds Nimble to Claude.